**Q: Beta header and data retention status for Managed Agents workload authorization grants?**

Workload authorization grants, the signed JWTs that let Claude Managed Agents obtain access tokens for an MCP server under their own identity, are a beta feature on the Claude API. The beta header is `managed-agents-2026-04-01`, and access to the grants is by request.

On retention, the feature is not eligible for zero data retention (ZDR). There is one exception: self-hosted Managed Agents under Legacy ZDR. Keep in mind too that Managed Agents sessions are stateful resources, so their transcripts persist until you delete them.